**Decision guide: SDK thread helper or a hand-written `thread` field?**

Message threads are a beta capability of the Claude Messages API: the conversation is held on the server for a short time, a create request starts it, and continue requests add only new messages. There are two ways to drive one.

**Write the field yourself** when you work from cURL or the CLI, or when you prefer ordinary SDK requests. You add `thread` to each request and attach the `message-threads-2026-08-12` beta header to all of them, not just the first. You also decide which fields appear on each request.

**Use the SDK helper** when you want requests assembled for you. It drops `system` and `tools` from continue requests, where they are not allowed, and repeats the fixed fields (those such as `model` that must stay identical) on each turn. In Python:

```python
client = anthropic.Anthropic()

thread = client.beta.messages.thread(
    model="claude-opus-5-6",
    max_tokens=1024,
    cache_control={"type": "ephemeral"},
    system="You answer questions about chess openings.",
)
reply = thread.send({"role": "user", "content": "What is a gambit?"})
```

The helper also covers paused turns. After a response ends with `stop_reason: "pause_turn"`, call `send()` with nothing in it; Go and C# spell it `Send()`, and Ruby uses `send_message()`. The helper sends a continue request with no messages, and on a 404 error it resends the full conversation in a new thread.

**Thread rules that remain whichever you pick.** A top-level `cache_control` of `{"type": "ephemeral"}` requests prompt caching on every turn, yet caching begins only once the conversation plus `system` and `tools` is at least the minimum cacheable length. If you rely on server-side fallback, a thread should not mix requests with and without `fallbacks`: the field belongs on all requests of that thread or on none.